Ingrid publishes a catalog of skills from her accounting team's MCP server and wants the build to stop on a bad skill, and also when a mistake leaves the catalog blank. The MCP Inspector CLI's `--verify` flag reports each outcome with a separate exit code:

```bash
mcp-inspector --cli node build/index.js --method skills/list --verify --require-digests
```

- `7`: a skill violates SEP-2640 through a conformance problem, or a digest or size mismatch.
- `8`: the CLI couldn't check every skill within its read bounds.
- `9`: a skill advertises no digests; this is the check that `--require-digests` adds to `--verify`.
- `13` (`skills_empty`): `skills/list --verify` had nothing to verify because the server returned an empty catalog.

The empty case is non-zero on purpose, since "verified" over no skills would be a false pass. Ingrid's build needs no extra count check for it.